Dynamic workflows, the JavaScript scripts that Claude writes in Claude Code to orchestrate many subagents in the background, are available on all paid plans. They can also be used with Anthropic API access and on three cloud platforms: Amazon Bedrock, Google Cloud's Agent Platform and Microsoft Foundry. The Pro plan has one extra step, because the feature has to be turned on there from the Dynamic workflows row in `/config`.